Creating AI scientist systems from any large language model (LLM) is the stated purpose of an ecosystem that, by its own listing, has 600+ scientific tools. The listing's tagline puts the aim as "an ecosystem for democratizing AI scientists". That ecosystem is ToolUniverse, and the Claude marketplace carries it as a plugin, the ToolUniverse connector.